**`eligibilityLists.download` (Anthropic TypeScript SDK, beta)**

`client.beta.userProfiles.eligibilityLists.download` fetches the content of an eligibility list. The first argument is the eligibility list's ID, and a request parameters object, written `{ ...params }`, follows it. The method sends GET /v1/user_profiles/eligibility_lists/{eligibility_list_id}/content. Its return type is `Response`, which differs from the sibling `retrieve` method in the same beta namespace, whose return type is `BetaEligibilityList`.

```ts
client.beta.userProfiles.eligibilityLists.download(eligibilityListID, { ...params }) // -> Response
```